**Gmail and Google Drive integrations for discovery work in Claude**

The Gmail and Google Drive integrations let Claude search discovery materials stored in those tools. Once a lawyer enables them, Claude can look through relevant contracts, amendments, email threads, invoices and other documentation. Connecting the tools where the discovery documents are kept supplies the context that Claude needs to build a chronology and analyze patterns in a case.